**Q: I keep seeing "MCP" in AI tooling discussions. What is it actually for?**

The letters stand for Model Context Protocol. It is an open protocol for integrating LLM applications, meaning software built around a large language model, with external data sources and tools. The problem it addresses is context: a model needs certain information and capabilities to be useful, and MCP gives developers a standardized way to connect the model to them.

The protocol is not tied to one kind of product. It applies if you are building an AI-powered IDE, if you are enhancing a chat interface, or if you are creating a custom AI workflow. In all three cases MCP is the standard connection between the LLM and the context it needs.